Before vacations, Grace, a finance analyst, used to send five separate messages to five colleagues, and people still texted her on the beach to ask where things stood.

If she runs her work from a Slack channel of her own with Claude Tag (Claude in Slack), that channel can cover for her. The preparation is short. She posts a single handoff message in the channel before leaving and pins it. She then gives Claude two instructions: answer questions from that message, and pause the channel's standing work, meaning scheduled posts such as a weekly digest. Both instructions can go at the end of the handoff itself. During her absence, colleagues tag `@Claude` in the channel to learn the status or owner of a piece of work, and the scheduled posts don't pile up unread.